Claude Tag, Anthropic's @Claude product for Slack, has memory across threads and days within a channel. Its context can draw on previous conversations and on channel-scoped memory, meaning memory tied to that channel. Anthropic's example is that what happened in Monday's standup can still be referenced on Thursday without anyone having to repeat it.